**Where a dropped file or folder ends up in Cowork**

A single file arrives as a copy in the first folder of the Cowork project, while a whole folder joins the project's list of folders as an extra mounted one. Anything that already lives within one of the project's folders is left in place, with no copy made and no new mount added. These are the outcomes of dragging files or folders into a Cowork project.